`status.reason` set to `null` is an inconclusive value in a closed Safety Case file. A Safety Case, part of Enterprise Frontier Safeguards (beta), asks your team to investigate a set of messages, and Anthropic keeps its file in your Case bucket. The `null` can appear there even when Anthropic holds your team's response, so it isn't evidence that the response went missing. On Claude Platform, reading the same Safety Case through the Safety Cases API always gives you a reason.